**Verifying a stored secret without showing it**

To confirm that a secret was saved properly while keeping it off the screen, switch to the account that the proxy runs as and inspect how large the stored value is. A private key has a second option: `base64 -d <file> | openssl pkey -noout -passin pass:` decodes the base64 text and hands it to OpenSSL. Printing the value is the method to avoid. This is how to check secret values for the self-hosted Agent Proxy in Claude Code.